**Room for one more tunnel client during a token switch**

Replacing a connect token on a Docker Compose install of a Claude Enterprise MCP tunnel needs headroom under the tunnel client limit, since an additional client briefly runs beside the existing one. This check reads the logs of the new container (`NEW`) before removing the old one (`OLD`):

```bash
sleep 5; docker logs "${NEW:?}" 2>&1 | grep "at capacity" ||
  { docker logs "$NEW" 2>&1 | grep "relay authenticated" && docker stop "$OLD" && docker rm "$OLD"; }
```

Output containing `at capacity` means you remove the new client, work through "The tunnel is at capacity", and only then retry.